**Our Claude Opus 5.5 batch jobs use `output-300k-2026-03-24` for very long reports. Can we carry that header over to Claude Mythos 5.1?**

Claude Mythos 5.1 isn't on the list of supported models. The `output-300k-2026-03-24` beta header allows up to 300k output tokens on the Message Batches API for these models: Claude Opus 5.5, Claude Opus 5, Claude Sonnet 5.5, Claude Sonnet 5, Claude Haiku 5.5, Claude Opus 4.8, Claude Opus 4.7, Claude Opus 4.6 and Claude Sonnet 4.6.

The maximum output listed for Claude Mythos 5.1 is 128K tokens, the synchronous Messages API limit. For reports that need the larger ceiling, stay on a listed model such as Claude Opus 5.5 and keep submitting through the Message Batches API with the beta header.